**Q: What did the MCP SDK Working Group set out to work on when it was first chartered?**

The initial charter of the Model Context Protocol SDK Working Group, dated 2026-04-28, listed three active work items:

- **2026-06-30 spec support across Tier-1 SDKs** had the status Planning and a target of 2026 Q3, and per-SDK maintainers were its champions.
- **Cross-SDK guidance for stateless transport adoption** was marked In progress with a target of 2026 Q2, championed by the WG Leads.
- **Quarterly tier review** was a recurring item, due each quarter and also championed by the WG Leads.

Tier-1 refers to an SDK's assignment under the SDK Tiering System, which the working group operates for the official MCP SDKs.